**`No external marketplaces are allowed.`**

This sentence can appear as part of Claude Code's refusal `Marketplace source '<source>' is blocked by enterprise policy`, shown on `/plugin marketplace add`, `update` or an install. It means the organization's `strictKnownMarketplaces` allowlist is empty. That allowlist is a managed setting holding the permitted sources of marketplaces, the catalogs that Claude Code installs plugins from. Ask the administrator to allow the source you need.